Sofia is building a small TypeScript tool that summarizes repositories, and her manager wants its usage on the AWS bill. She is already logged in to AWS on her laptop and would like the script to use that login.

The TypeScript Agent SDK can target Claude Platform on AWS, the Anthropic-operated Claude API with AWS authentication. She sets environment variables before calling `query`:

```typescript
import { query } from "@anthropic-ai/claude-agent-sdk";

process.env.CLAUDE_CODE_USE_ANTHROPIC_AWS = "1";
process.env.ANTHROPIC_AWS_WORKSPACE_ID = "wrkspc_01ABCDEFGHIJKLMN";
process.env.AWS_REGION = "us-east-1";

for await (const msg of query({ prompt: "What's in this repo?" })) {
  console.log(msg);
}
```

No key appears because this code relies on the ambient AWS credential chain for SigV4, the method of signing requests with AWS credentials. Sofia swaps in her own workspace ID. To authenticate with a workspace API key instead, she would set `process.env.ANTHROPIC_AWS_API_KEY` the same way.